**Files that skill scanning skips by name**

Skill scanning in Claude Desktop on third-party (3P) skips some files because of their file names, for example PNG and JPEG images, PDFs, and dependency lock files such as `package-lock.json`. In a skill, the scan doesn't look at what these files contain, so a script saved as `logo.png` isn't read. In a plugin, the scan reads an image or a PDF only if the file holds plain text.